**Q: Apollo filters in the Small Business plugin's lead-finder skill: which ones, what order?**

Six filters, which the lead-finder sourcing guide in Anthropic's Small Business plugin ranks in rough order of value for this segment:

1. Industry and sub-industry
2. Employee count band
3. Location radius from the owner
4. Technologies in use, where that indicates fit
5. Recent hiring activity
6. Funding or ownership change

The technology filter carries a condition, since it is listed as useful where the technology a company uses indicates fit. The guide also tells Claude how to run the search: filter on the dimensions of the customer profile, then pull contacts and signals in the same pass.